**Workspace `id` and `created_at` in Claude Tag**

The `id` of a Claude Tag Slack workspace in the beta Claude API starts with `slws_`. It stays fixed for as long as the workspace is set up, and so does `created_at`, the time the workspace was set up by whichever route. Removing a workspace and setting it up again produces a new `id`, while the old one keeps returning 404. The new `id` can be found by looking the workspace up by its Slack identifier.

```
GET /v1/organizations/claude_tag/slack_workspaces?slack_workspace_id=T0123ABCD
```